**Looking up a profile's keys, buckets and region status on Google Cloud's Agent Platform**

To find out which encryption keys and storage buckets a user profile has for Claude on Google Cloud's Agent Platform, and what status each region is in, send a GET request to the profile's Google data controls path in the beta Claude API:

```
GET /v1/user_profiles/{user_profile_id}/providers/google/data_controls
```

Put the profile's ID in place of `{user_profile_id}`. One call covers the keys, the buckets and the per-region status. The API reference names this beta operation Get Google-Managed Data Controls.